**`chan_` and `claude_proj_`: two forms of project ID**

`chan_` and `claude_proj_` are the prefixes of claude.ai project IDs used in Claude Enterprise project tag requests. The first marks a project in the new projects experience and the second marks a classic project. Either kind goes in the same position, such as the first argument below in the Python SDK. The beta project tag endpoints of the Admin API don't list projects, so the ID must come from elsewhere.

```python
client = anthropic.Anthropic()

client.beta.organization.apps.projects.tags.retrieve(
    "claude_proj_01KGp4eZNug9ri4kE35RSppq"
)
```